**Data Processing Addendum (DPA)**

The Data Processing Addendum, abbreviated DPA, is an Anthropic document that commercial customers can view and sign. The way to do both is explained in the Anthropic Privacy Center article "How do I view and sign your Data Processing Addendum (DPA)?" It is listed at privacy.claude.com in the Commercial Customers collection, whose scope is the API, the Console, and the Team and Enterprise plans.